Counting days on a wall calendar, a new clinic student realizes she doesn't know which rules govern the counting itself. The Illinois bands file in the Claude for Law School Clinics plugin, `legal-clinic/references/plausibility-bands/IL.md`, says that computation-of-time rules apply to every deadline entry, and it points to where they are found. For Illinois courts it names 735 ILCS 5/1-109 on computation of time, Supreme Court Rule 12 on service-method extensions, and the local rules of the circuit court handling the matter. For federal courts it names FRCP 6(a) and FRCP 6(d). A typical range in the file's tables is only a plausibility window, so her real date comes from applying these rules for the right court. Like the file's other citations, they are `[model knowledge — verify]` unless replaced.